A family-law solo emails clients after each hearing and phones a former mentor about hard calls, and she wants drafts that sound like her. The litigation-legal plugin in Anthropic's claude-for-legal repository gathers this on the solo path of its `/cold-start-interview` skill. It asks how often she updates clients (weekly, monthly, event-based), in what form (call, email, letter, portal), and her default settlement posture with clients. It captures her own framework for case value or exposure without judging it. For second opinions it asks for a name, a role, or "nobody — I decide on my own." The skill treats a written client update as the solo equivalent of an in-house board memo; if she shares a redacted one, Claude is told to extract its structure and tone for the house-style section.